"Who on our side can actually do this, and is our account ready?" The question comes from the project lead of a museum audio-guide script writer, who is assigning the task of putting Claude data under the team's own AWS key.

For customer-managed encryption keys (CMEK) with AWS KMS, the organization has to meet three conditions before setup begins:

- CMEK is turned on for the organization.
- The Compliance API is on.
- Anthropic has approved the organization for Access Transparency.

The role matters too. On Claude Platform, the person doing the Claude side of the setup must be an Organization Admin. On Claude Enterprise, that person must be an Owner or Primary Owner. If the lead's chosen developer holds none of these roles on the product the team uses, the Claude steps go to someone who does.